While testing a subtitle-polishing tool, a developer switches to a different AWS region and finds that the key he created an hour earlier no longer gets him through to Claude. It is nowhere near half a day old.

His key is a short-term bearer token (an Amazon Bedrock API key) for Claude in Amazon Bedrock on `bedrock-mantle`. Three properties define this type:

* **Region:** it works only in the AWS region where it was generated.
* **Lifetime:** it lasts up to 12 hours, or until the AWS session that generated it ends, whichever comes first.
* **Permissions:** it carries those of the IAM identity that generated it.

The region rule explains his symptom, and the fix is to generate a new token in the region he is now calling. He should also expect that a token can stop before the 12-hour mark if the session behind it ends sooner.